A tool definition in a Claude-based booking assistant for hair salons contains a private access token in its description, left there as a shortcut. One salon franchise owns the storage for its safety data and also chats with the assistant daily. The developer reasons that the stored text is encrypted, so the token is safe.

That reasoning fails under Enterprise Frontier Safeguards (EFS) on Claude Platform. The developer's prompts and instructions are stored in the customer's bucket as Sealed Safety Data, which is encrypted and which the customer's team can't read. But a customer who both holds the bucket and sends requests might infer text the developer adds to those requests, including the system prompt, tool definitions, and tool results. This applies even when there is no Safety Case for the team to review.

The token should come out, and secrets should stay out of all three.